The cost report for a travel-itinerary builder multiplies all of a request's tokens by the preferred model's prices. It goes wrong whenever that model declines and a backup model answers.

On Claude Platform the decline is a refusal and the retry is a fallback. Neither carries a charge of its own, so there is no extra fee to add. Each attempt is priced at the model that ran it: a billed refusal at the refusing model's prices, and the retry as a separate charge at the fallback model's prices, added on top.

For example, 20,000 uncached input tokens in a billed, before-output refusal on Claude Opus 5.5 cost $0.08 USD at $4 per million. The same input count retried on Claude Opus 4.8 costs $0.10 at $5 per million, plus output. The report needs one line per attempt.